**A colleague says a config change to our Claude Enterprise MCP tunnel can go out without interrupting service, even with a single Docker Compose host. How would that work with one machine?**

It works by overlap. From the same directory, you start a second Compose project while the first one keeps serving, and you stop the first one last.

The method is available only when all four of these hold:

- The tunnel is below its tunnel client limit.
- `docker-compose.yaml` defines no service besides `setup`, `mcp-proxy` and `tunnel-client`.
- That file has no `name`, `networks`, `ports`, `container_name` or named volume.
- Your MCP servers don't use the first project's Docker network, since the second project gets its own.

If any one fails, deploy the change the ordinary way, with a gap.